The TypeScript `body` option and the C# `MessageCreateParams.FromRawUnchecked()` option replace the whole request body. When you use them to add `user_profile_id` with an earlier SDK version on Amazon Bedrock `bedrock-runtime`, include every field of the request alongside the user profile ID. In any SDK language, keep the rest of the body as it is, because the SDK builds the URL from the body's `model` and, when you stream, from `stream: true`.